**Ways to Pay for a Saily eSIM: A Comparison**

The Claude marketplace listing for Saily, an eSIM store that sells travel data plans, describes more than one way to finish a purchase with the Saily MCP (Model Context Protocol) server. The options differ in who completes the checkout and in which payment mechanism is involved.

| Route | How the purchase is completed | Mechanism named in the listing |
|---|---|---|
| Agent-completed purchase | The AI agent searches plans, creates a checkout session and completes the purchase | Shared Payment Tokens (SPT) via Stripe's agentic commerce infrastructure |
| Website checkout | The user is redirected and completes checkout directly | The Saily website |
| Direct REST-based purchase | The purchase is made directly over REST | Machine Payment Protocol (MPP) |

The first two rows are presented as alternatives to each other. With Shared Payment Tokens, the agent carries the order through to completion. With the redirect, the user takes over the last step on Saily's own site. The third row comes from the server's protocol support: MPP is the protocol it supports for direct REST-based purchases.

Authentication is a separate matter from payment. For authentication, the Saily MCP server supports OAuth 2.1 with PKCE. The three abbreviations thus have distinct jobs in the listing: PKCE accompanies OAuth 2.1 for authentication, SPT is what agents use to complete purchases through Stripe's infrastructure, and MPP serves direct purchases over REST.